# Design note: who may do what in an SDK-launched dynamic workflow

**Context.** A Python service uses the Claude Agent SDK (0.2.90 or later) to start a Claude Code dynamic workflow, a JavaScript script written by Claude that spawns subagents. Three layers are involved, and each has different powers.

**The session.** No interactive permission prompt ever appears in the Agent SDK. Tool calls are governed by the rules in the configuration, so the service states its allowlist explicitly:

```python
options = ClaudeAgentOptions(
    cwd=str(WORKSPACE),
    model=MODEL,
    allowed_tools=["Read", "Write", "Edit", "Glob", "Grep", "Workflow"],
    permission_mode="acceptEdits",
    max_turns=40,
    setting_sources=[],
)
```

The list is not an absolute wall. A non-interactive run allows read-only commands automatically and denies the others, so a read-only `Bash` call can go through although `Bash` is absent above.

**The subagents.** Every agent the workflow spawns inherits this same allowlist and runs in `acceptEdits` mode. Choosing the list therefore sets the tools for the whole fleet.

**The script.** Filesystem and shell are both out of the orchestration script's reach. Only its agents act on them.

**How data moves.** An agent delivers what it found as its return value, and that is the route by which results land in script variables. Report files are not the channel: in the Claude Cookbook's runs, an agent attempting to write something like `SUMMARY.md` was instructed to return the content instead. Actual deliverables are treated differently. Code, data files and converted documents are written to disk in the normal way, and the allowlist above includes `Write` and `Edit`.